A developer whose Claude request was refused may want to resend it to another model without paying to cache the conversation a second time. The refusal hands back a token for this purpose, and presenting it on the retry produces a bill calculated as if that second model had held the conversation from the start. It may also let the new model pick up a half-written answer and finish it. On the Claude Messages API this mechanism is called fallback credit, and it is in beta under `fallback-credit-2026-07-01`.